**Q: Is the "grade the work, then retry" feature its own product with a short list of compatible models? I can't tell where it lives.**

You're describing outcomes, and they live inside the Managed Agents API on Claude Platform. That API has beta status and supports outcomes on all models in the Managed Agents lineup, such as `claude-sonnet-5-6`, `claude-mythos-5-2` and `claude-opus-4-6`.

To start one, send a `user.define_outcome` event to a Managed Agents session:

```json
{
  "type": "user.define_outcome",
  "description": "Build a DCF model for Costco in .xlsx",
  "rubric": { "type": "file", "file_id": "file_01..." },
  "max_iterations": 5
}
```

A grader is then provisioned automatically to score the result against the rubric, a markdown document of criteria, and its feedback goes back to the agent. The beta header `managed-agents-2026-04-01` is required.